**Loading the MCP servers you pass and skipping `.mcp.json`**

You may want a Claude Code session to use the Model Context Protocol (MCP) servers supplied with `--mcp-config` while ignoring ones configured elsewhere, for example in the `.mcp.json` file that holds a project's shared servers. Starting the session with `--strict-mcp-config` does this. From Claude Code v2.1.246 onward, the session also omits the approval prompt for those project-scoped servers it isn't loading; that part needs v2.1.246 or later.